**429 on token refresh, no `retry-after` header. How long do I wait, and is the token still good?**

The token is still usable. When a Linked billing refresh to `auth.claude.com` (Claude Platform OAuth, beta) gets a `429`, nothing was revoked, so the customer's stored refresh token is the one to send again. The only question is timing. If the response has a `retry-after` header, wait at least as long as it says. When the header is missing, as in your case, back off on your own schedule before the next attempt. You don't need to link the customer again. If you use Anthropic's full refresh sample, note that it reports a `429` as an error and leaves the wait and resend to you.